**Comparison: paired and single-purpose mutations on Linear issues**

Besides general edits, the Linear GraphQL API has small mutations that each change one thing about an issue. The linear-api skill's API reference, in the anthropics/claude-tag-plugins repository, lists them as follows.

| Purpose | Apply | Counterpart |
|---|---|---|
| Archive | `issueArchive(id)` | `issueUnarchive(id)` |
| One label | `issueAddLabel(id, labelId)` | `issueRemoveLabel(id, labelId)` |
| Subscription | `issueSubscribe(id, userId)` | `issueUnsubscribe(id, userId)` |
| Reaction | `reactionCreate(input)` | `reactionDelete(id)` |

Deleting and archiving are separate operations. `issueDelete(id)` is a soft delete that moves the issue to trash, whereas `issueArchive(id)` archives it and `issueUnarchive(id)` restores it.

Reactions reach further than the other rows in the table. The `input` of `reactionCreate` names one of `commentId`, `issueId` or `projectUpdateId`, so the target can be a comment, an issue or a project update. Its `emoji` value is a shortcode, such as `"+1"` for 👍.

Links between issues are described with one vocabulary for writing and another for reading. `issueRelationCreate(input: {issueId, relatedIssueId, type})` connects two issues, and `type` must be `blocks`, `duplicate`, `related` or `similar`. On the `Issue` type, the `relations` field covers blocks / blockedBy / related / duplicate. The value `similar` is therefore listed only for creation, and blockedBy only for reading.

A similar pairing appears among the `Issue` fields for text: `description` is Markdown and `descriptionState` is ProseMirror. Two more fields with a defined meaning are `priority`, which runs from 0 to 4, and `branchName`, the suggested git branch.